The Microsoft Learn MCP Server is a remote MCP server, and it uses streamable HTTP. Both properties are stated on its Claude marketplace listing, the page for the Microsoft Learn plugin. Clients such as GitHub Copilot and other AI agents use this remote server to bring in information from Microsoft's official documentation.